**Q: We put a session budget on our Managed Agents sessions and a spend limit on the workspace. So our cost per task should drop now?**

Neither control lowers cost per task. Both are backstops on Claude Platform that cap the damage. A Managed Agents session budget is a hard dollar stop, with its amount given in cents, so "500" is $5. A workspace spend limit is the final backstop for the whole workspace.

The budget control that saves per-task money is the task budget, because the model sees it and paces itself. Task budgets are advisory, in beta, subject to a streaming requirement, and not offered on every current Claude model. One caveat on your workspace limit: on the Default Workspace it can miss some usage, including Managed Agents sessions, which the organization's spend limit covers.